The sub-processor items in the DPA checklist of Anthropic's compliance-check skill (legal plugin) cover four points in a Data Processing Agreement. There should be a written authorization requirement, general or specific. If authorization is general, changes must be notified with an opportunity to object. Sub-processors must be bound by the same obligations through a written agreement, and the processor remains liable for their performance. The skill flags blanket sub-processor authorization without notification as a loss of control over the processing chain; its standard position is to require notification with a right to object. It does not provide legal advice.